**Tagging `@Claude` in an absent colleague's channel**

Mentioning `@Claude` in someone's own Claude Tag channel, the Slack channel they set up to work with Claude, is how a teammate gets answers while that person is away. The teammate can ask where a piece of work stands or who owns it. Claude's reply draws on three things: the handoff message the owner pinned before leaving, the channel's history, and channel memory, which is what Claude has learned and accumulated in that channel.